**Archive Service Account and live federation rules**

The Archive Service Account endpoint of the Claude API, `POST /v1/organizations/service_accounts/{service_account_id}/archive`, rejects a request with HTTP 400 if any live federation rule still targets the service account. A live rule is one that has not been archived, and federation rules are where a service account's authorization lives. Two fixes clear the way: archive those rules first, or change their target to another service account.